**Q: Longtime Cowork user here. My projects and connectors were supposed to carry over when it merged with chat, yes? And my partner, who only chats, didn't need to relearn anything?**

Yes on both counts, according to Anthropic. Its September 16, 2026 announcement of the merger of Claude Cowork and chat said that Cowork users would find everything where they left it: chats, projects, artifacts, connectors, and skills. They could open the app and pick up where they left off. People who mostly use chat, Anthropic said, don't have to do anything different. For chat users who want to hand over something bigger, it suggested trying the next report or deck they would normally build themselves.